`withOptions()` and `new Anthropic()` in `@anthropic-ai/sdk` v1, the Claude API TypeScript SDK, each accept at most one of `apiKey`, `authToken`, `credentials`, `config` and `profile`. Two or more throw a `TypeError`, with `null` and `undefined` not counted. In v0, `{ apiKey, credentials }` sent the key and ignored `credentials`. A credential given to `withOptions` replaces the copied client's, so `apiKey: null` is unnecessary beside `authToken`.

```typescript
const client = new Anthropic({ credentials });
const copy = client.withOptions({ authToken });
```